**Reports with chat and session tags after a retag or a move**

A report with chat and session tags keeps earlier usage under the value it already had. Someone may later change the tag, or move the chat or session into or out of a claude.ai project, and that usage stays put. One exception exists: some older usage, after a move. This behavior applies to the Usage and Cost Analytics API beta offered to eligible Claude Enterprise organizations.